A finance analyst at a research institute has to show how much of the monthly Claude spend comes from the meetings product and how much from the science product. So far she has exported totals and split them by hand in a spreadsheet.

The usage and cost reports, reached through the Anthropic Python SDK, have a product filter suited to this. Version 2.21.0 (2026-12-14) added Claude Meetings to that filter, and version 2.23.0 (2026-12-18) added Claude Science. The developer who writes her reporting script needs 2.23.0 or later to have both values, and can then filter the reports by each product.

Version 2.21.0 also added chat and session tags to the usage and cost reports, which gives her another detail to work with beyond the product.